**Memo to a new teammate: making changes to our Managed Agents agents**

Welcome. You will soon be asked to change one of our agents in Claude Managed Agents, the stored configurations that our sessions run on. These are the habits we follow.

Start by deciding whether the request is a change at all. Our test is the `name` field. If the result would keep the same name, it is the same agent with adjusted behavior, and you update it with `POST /v1/agents/{id}`. Sharpening the changelog writer's prompt or giving it one more tool passes that test. Turning it into a bug triager does not, since that is a different purpose and persona, and it belongs in a new agent created with `POST /v1/agents`.

Next, send only what you mean to change. Fields missing from the request keep their stored values. Whatever you do include replaces what was there: `model`, `system`, `name` and `description` are overwritten, and `tools`, `mcp_servers` and `skills` are swapped out as entire arrays.

That last rule catches people. The array you submit becomes the full list, with no merging. When you add an MCP server, fetch the agent first and submit the current servers plus the new one. The same goes for tools and skills.

Finally, include the `version` you read when you fetched the agent:

```
POST /v1/agents/agent_abc123
{"version": 12, "system": "Write changelog entries in past tense."}
```

The field is optional, but supplying it is the recommended default for people editing interactively. It must be 1 or higher. If one of us updated the agent after you read it, the numbers no longer match and you get a 409. Fetch the agent again, check that your edit still makes sense, and resend it with the current version.